An engineer maintaining a conference-scheduling agent is filling in her team's internal reference sheet of Claude Platform features. She copies each feature's stated terms into a row, and she expects to research the HIPAA column separately for the memory cleanup job and for every other piece of the agent stack.

The cleanup job is a dream, a research preview feature of Claude Managed Agents that reads a memory store and past session transcripts and outputs a reorganized memory store. Its HIPAA status is "Not eligible." She doesn't need a separate search for the neighboring rows, because the ineligibility applies to all Managed Agents sub-features. She enters "not eligible for HIPAA" once for Managed Agents and notes that it covers dreams along with the other sub-features.